A developer running a recipe-planning assistant on Claude Managed Agents has watched its memory fill with duplicate notes about household tastes. Before scheduling a cleanup, she has to tell her co-founder what it will cost, and she assumes there is a separate per-job fee to look up.

The cleanup she wants is a dream, a research preview feature of Managed Agents. A dream is an asynchronous job that reads an existing memory store and past session transcripts, then writes a new, reorganized memory store. Dreams are billed at standard API token rates for the model selected for the job. If she creates the dream with `model="claude-opus-5-6"`, the tokens it uses are charged at the standard rates for Claude Opus 5.6. Her estimate therefore starts from the token prices of whichever supported model she names when creating the dream.